The shared inbox of a hotel group mixes complaints, supplier bills, long booking threads and questions meant for other departments. Wei, the operations manager, asks a developer which of these chores could be automated with one approach.

The listener pattern of the Claude Agent SDK email-agent demo (anthropics/claude-agent-sdk-demos) fits. Listeners are TypeScript files that respond to email events and can spawn Claude subagents with `context.callAgent()`. The demo names five use cases:

- **Smart categorization:** AI determines the category, and code applies labels.
- **Sentiment analysis:** AI detects urgency, and code prioritizes.
- **Content extraction:** AI extracts structured data such as invoices and dates.
- **Decision routing:** AI classifies, and code forwards to the right team.
- **Summarization:** AI summarizes threads, and code stores the result in a database.

Wei's developer should know that the demo's finance example marks its `callAgent()` option "when callAgent is implemented".